**The `expected` field in an eval case**

In an eval for a Claude-powered app (a set of inputs, a way to run the app on each, and a way to grade each output), most cases carry an `expected` field next to the input. Its contents depend on the grader. A programmatic check, such as exact match, stores the literal target there. Pairwise comparison, where a judge model picks the better of two outputs, stores the baseline response. A pointwise rubric, where a judge scores one output against criteria, might store the per-case rubric text. So `expected` is not always a ground-truth answer.